**Auto mode checks for subagents on Amazon Bedrock**

Auto mode checks are reviews that Claude Code asks Amazon Bedrock to perform on Claude's actions before they run. They are requested by default in auto mode, but subagents have an exception. When a subagent runs on Sonnet 4.5, Opus 4.1, or an older model, Claude Code doesn't ask Amazon Bedrock to check it. The remedy is in the subagent's `model` field: set it to the full ID of a newer model, such as Sonnet 5, and that subagent gets the checks.